# Troubleshooting a gateway behind Claude Desktop on 3P

These entries apply to Claude Desktop on 3P with the Gateway inference provider.

**A request fails shortly after the idle timeout, although a longer wait was expected.**
Check whether the gateway sends keep-alive pings, meaning SSE `ping` events or `:` comment lines. The key `inferenceStreamIdleTimeoutSec` adds its seconds to a wait of at least about five minutes only while pings come in. On a fully silent stream, every attempt gives up a minute or so after the configured seconds pass. If response headers never arrive, the attempt lasts 15 minutes at most.

**The timeout is 1,800, yet Code tab sessions end sooner.**
This is expected. The Code tab ends a session after 16 minutes of silence, and values of `inferenceStreamIdleTimeoutSec` over 900 gain nothing on that tab.

**Safe actions are blocked, or messages fail, with server-side checks on.**
When `inferenceGatewayAutoModeServerChecks` (**Server-side Auto mode checks**, deprecated for Auto mode in favor of **Allow Auto mode**) is on, Auto requests and Manual requests from the Claude tab include an `anthropic-beta` value and `safeguards`. The latter holds session details such as rules, folder paths and a user name. After Anthropic ends its built-in check of risky actions, other modes can send both items too, for browser actions, wherever Auto mode is allowed.

Confirm that the gateway does two things:

1. It forwards the `anthropic-beta` value and `safeguards` unchanged.
2. It returns `safeguard_results` and tool-use IDs unchanged.

Without the built-in check, a result that the gateway drops can block an action that was safe. If messages fail, switch off both **Server-side Auto mode checks** and **Allow Auto mode**, then have users restart.